pAE_interaction is the interface predicted aligned error (pAE) that AlphaFold2 (AF2) gives for a binder–target complex, and a value below 10 is the conventional pass mark for de novo binder designs. Bennett et al. (Nat Commun 2023), running AF2 with a target template plus an initial guess, reported "sharp increases in success rates for designs with pAE_interaction < 10". The binder-gauntlet thresholds reference in anthropics/life-sciences warns that the mark is calibrated for AF2 with initial guess and that other predictors' PAE values have not been calibrated this way.